# Defining a subagent with `AgentDefinition` in the TypeScript Agent SDK

A subagent defined in code, rather than in a file, is described in the TypeScript Agent SDK (`@anthropic-ai/claude-agent-sdk`) by the `AgentDefinition` type. Two fields are mandatory. `description` says in natural language when the agent should be used, and `prompt` holds the agent's system prompt. Everything else is optional.

```typescript
import type { AgentDefinition } from "@anthropic-ai/claude-agent-sdk";

const changelogWriter: AgentDefinition = {
  description: "Use when a release needs a changelog entry",
  prompt: "You write short, accurate changelog entries.",
  model: "sonnet",
  skills: ["changelog-style"],
  effort: "low",
  memory: "project"
};
```

This definition has no `tools` field, so the agent inherits every tool available to subagents. Supplying `tools`, an array of tool names, states which tools the agent can use. Skills travel through a different field: `skills` takes skill names and preloads those Skills into the agent's context.

The `model` field overrides the model for this one agent. It accepts a full model ID or an alias such as `'fable'`, `'opus'`, `'sonnet'`, `'haiku'` or `'inherit'`. Writing `'inherit'` and leaving the field out are separate choices. The first selects the model of the agent that spawned this one, and the second lets Claude Code choose by the subagent model order.

Reasoning effort is set with `effort`, either as one of the named levels `"low"`, `"medium"`, `"high"`, `"xhigh"` and `"max"` or as an integer. The agent's memory source is set with `memory`, whose allowed values are `'user'`, `'project'` and `'local'`.